Creating a business record, updating one, or managing business activities through an AI assistant depends on having the required permissions. When those permissions are in place, the Zoho Solo MCP connector can do all three, according to its Claude marketplace listing. The connector appears there under the name Zoho Solo and is also called the Zoho Solo MCP Server.